**Delivering a test report after a text-only reply**

A reply to an async tool conversation can consist of text alone while a background test run is still going. Anthropic's Python loop for the Claude Messages API handles it in a set sequence. It saves the reply with `add_response(response.content)`. It then waits for background work and collects the late results, the final outcomes of running calls, with `take_finished(MAX_IDLE_SECONDS)`, whose limit is 1800 seconds. If results came back, `add_results(late_results)` stores them and another request goes out. If the list is empty, the function returns. All of this is the branch under `if not calls:`, where `calls` lists the response's `tool_use` blocks.